**Why read-only tools behind a gateway get no prompt exemption**

An organization that puts its own gateway in front of a service such as Linear will find that the read-only MCP tools are handled like every other tool on that server. The same happens for a server at another path on the vendor's host. The prompt-free treatment of read-only tools, available in Claude Desktop on 3P from 20.3155.0, depends on recognizing the remote server. Apart from a Microsoft 365 server that the organization hosts, recognition relies on the exact `url` in the `managedMcpServers` entry, for example:

```json
"url": "https://mcp.linear.app/mcp"
```